**Can `content` be a bare string in a Python deployment's starting message?**

*I'm scripting a Friday scan with the Anthropic Python SDK and want to see the exact event shape, plus the rest of the call.*

Write it as a list of content blocks: the `user.message` event holds a `text` block. Scheduled deployments in Claude Managed Agents (beta) are created with `client.beta.deployments.create(...)`, using keyword arguments:

```python
deployment = client.beta.deployments.create(
    name="Weekly compliance scan",
    agent=agent.id,
    environment_id=environment.id,
    async_tools={"type": "enabled"},
    initial_events=[
        {
            "type": "user.message",
            "content": [{"type": "text", "text": "Run the weekly compliance scan."}],
        },
    ],
    schedule={
        "type": "cron",
        "expression": "0 20 * * 5",
        "timezone": "America/New_York",
    },
)
```

Here `agent` and `environment` are objects you already have, and only their IDs are passed. The SDK adds the `managed-agents-2026-04-01` header for you.